**Q: `prompt=select_account` ignored on auth.claude.com. Bug?**

That's expected behavior. The Linked billing approval page at `auth.claude.com` doesn't let your app pick the Claude account, and neither of the OpenID Connect parameters `prompt=select_account` and `login_hint` changes which one it uses. It works with the Claude account that's signed in to the browser, and the organizations it offers are limited to that account's Claude organizations.

Account choice stays with the person approving. The page shows which account is signed in and lets them switch, so a line in your own UI reminding them to check it does more than any parameter. Linked billing is part of Claude Platform OAuth, which is in beta, so parameters and behavior can change.